Marco manages a small design studio and wants help sorting the requests in #design-requests. He has put it off, assuming he must first hook up the studio's document drive and ticket tracker, which would mean waiting on an administrator.

He can start without either. Request triage with Claude Tag, Claude's presence in Slack, works on Slack content alone and needs no connections. Two kinds of connection are optional extras:

- **Knowledge and docs**, such as Google Drive or Notion. This lets Claude read a runbook (the team's document of settled answers) or past decisions that the team keeps in a doc.
- **Issue tracking**, such as Linear or Jira. This lets Claude file routed items as tickets.

Marco can set up triage today on Slack content, and ask an admin to add a Linear connection later if he wants routed requests filed as tickets.